Where Claude is deployed decides which kind of web search you can use. On Google Cloud, the Google managed offering is limited to basic `web_search_20250305`, while the Anthropic managed offering goes further. Microsoft Foundry splits similarly: it is listed as basic-only, except for deployments hosted on Anthropic. Those Anthropic-hosted Foundry deployments, Anthropic managed Google Cloud, Claude Platform on AWS and the Claude API all let code filter search results ahead of the context window. That added feature is dynamic filtering.